PGA – Play Golf, the Claude marketplace app for finding a golf coach, provides four tools:

```
book_golf_lesson
get_golf_coach_availability
search_golf_coaches
search_golf_programs
```

The app is meant for comparing coach offerings, viewing availability and booking a lesson with a PGA of America Golf Professional. Two of the tool names begin with `search_` (one for coaches, one for programs), while the other two concern availability and booking.